Before a Zoom webhook event reaches the Meeting State Store in the Zoom plugin's design for high-volume meeting creation, its signature is verified, it is placed on a Durable Queue, and Projection Workers process it. The plugin, a partner-built Claude plugin, calls this sequence Webhook Ingress. For failures, the same High-Volume Meeting Platform architecture groups Retry Workers, a Reconciliation Poller and dead-letter queue (DLQ) Replay under the name Recovery.